A logistics company is building a contract-drafting assistant and wants to run it on Claude Fable 5.2. The engineering lead has heard that zero retention and the most capable models can go together and wants to know what that arrangement is called.

It is Enterprise Frontier Safeguards (EFS), which is Zero Data Retention (ZDR) for eligible organizations that use Claude's most capable models, Claude Fable 5.2 among them. Under EFS, Anthropic doesn't retain the assistant's prompts and responses. Sealed Safety Data, meaning the prompts, responses and model reasoning encrypted in Anthropic's format, is written to storage that the company owns.

EFS is in beta. It is available under the company's agreement with Anthropic, such as the Internal use only terms, the Commercial Terms of Service and the Service Specific Terms, and the organization must be eligible.